When a dataset has only one batch, highly variable genes can be chosen without normalizing the original AnnData object. A copy, `adata_hvg`, goes through `sc.pp.normalize_total(adata_hvg, target_sum=1e4)` and `sc.pp.log1p(adata_hvg)`, and `sc.pp.highly_variable_genes` runs on it with `flavor="seurat"` or `flavor="cell_ranger"`. The result returns to the original through `adata.var['highly_variable'] = adata_hvg.var['highly_variable']`. This is the single-batch procedure in the data preparation reference of the scvi-tools skill in Anthropic's Bio-Research plugin.